**`/ultrareview` and `/code-review ultra` in an untrusted session**

`/ultrareview` and `/code-review ultra` are commands run inside a Claude Code session, and both can stop with this message:

```text
Ultrareview did not start: "<folder>" is not trusted, and this session started without asking whether you trust it
```

To recover, start `claude` in that folder without `IS_DEMO` set, accept the workspace trust dialog, and run the command in the new session.